**Q: We've turned off the telemetry that goes to Anthropic in our Claude Desktop third-party deployment. Does that leave us with no record of what happens in sessions?**

No. Claude Desktop on third-party (3P) can export session activity to an OpenTelemetry collector that your organization runs, and that export works independently of what is sent to Anthropic. For environments that disable Anthropic-bound telemetry, it is the recommended way to retain an audit trail. You point the app at your collector with the `otlpEndpoint` configuration key.

Know its limit before you rely on it: the export isn't a complete record of a session. By default it carries session metadata such as event names, durations, token counts and errors, along with the signed-in user's identity, but not message content.